**`app.entrypoint` values in Claude Code telemetry**

`app.entrypoint` is a Claude Code OpenTelemetry attribute that shows how a session was launched. Values include `cli`, `sdk-cli`, `sdk-ts`, `sdk-py` and `claude-vscode`. Claude Desktop Code tab sessions outside the cloud report `claude-desktop`, and the same sessions on a third-party deployment report `claude-desktop-3p`. Claude Tag sessions report `claude-in-slack`. Cloud session values include `remote`, plus `remote_desktop` for sessions started from Claude Desktop and `remote_mobile` for sessions started from the mobile app. The attribute is off by default and is controlled by `OTEL_METRICS_INCLUDE_ENTRYPOINT`.

```bash
export OTEL_METRICS_INCLUDE_ENTRYPOINT=true
```